**Remote and local MCP servers in a Claude plugin**

A Claude plugin, the package developers build for Claude users, can reference remote MCP servers, local MCP servers, or both, and it can reference more than one of each kind. The two differ in reach. Remote servers work for users on every surface. Local servers run in Claude Code and in a Cowork session that runs on the user's computer in the desktop app, but not in chat. For that reason most plugins reference remote servers.